# Questions and answers: Claude Code versions for loops, cloud tasks and `REPL`

**How do TypeScript Agent SDK versions relate to Claude Code versions?**
`@anthropic-ai/claude-agent-sdk` bundles a Claude Code binary, and SDK v0.3.191 bundles Claude Code v2.1.191. A feature that needs a given Claude Code version needs the SDK release with the same patch number or a later one.

**Which version can end a self-paced `/loop` through `ScheduleWakeup`?**
Claude Code v2.1.202 or later. Passing `stop: true` to the `ScheduleWakeup` tool ends the loop and cancels the wakeup that was pending. The tool's other boolean, `noop`, has a different job: when `true`, it reports a wake-up where nothing changed.

**When can a GitHub event fire a cloud scheduled task?**
A cloud scheduled task is a scheduled or triggered Claude Code run hosted in the cloud. From v2.1.225, the `RemoteTrigger` tool's `create_webhook_trigger` action connects an event source to a task that already exists. The action's `body` identifies the task to fire, the source and the events.

**What is needed to inspect past runs of such a task?**
Claude Code v2.1.227 or later, for both relevant `RemoteTrigger` actions. `list_runs` returns a task's recent runs. `get_run_log` reads a single run's log, chosen by a `session_id` found in a `list_runs` result. Either action takes `cursor` for paging.

**What did `CLAUDE_CODE_REPL=1` do?**
Up to and including v2.1.274, placing it in the SDK's `env` option enabled an experimental tool named `REPL`. That was an earlier tool with the same name as today's `REPL`, which runs the JavaScript that Claude writes in Code Mode.